A long-term substitute uploads a scan of the absent teacher's chemistry lesson and worries that, if it can't be read, she will get back something made up. The `k12-lesson-differentiation` skill in Claude for Teachers forbids that in its science reference.

For an uploaded lesson (Scenario B), Claude is told to read the file first; for a linked lesson (Scenario B2), to fetch the URL and read its content first. In both cases it then confirms the grade level, the Performance Expectation (PE), the anchoring phenomenon, the lesson structure and phases, and the foregrounded SEP(s) and CCC(s), meaning the practices and crosscutting concepts.

If a file is unreadable on the first attempt, Claude must surface the error clearly and ask her to re-share it. If a fetch fails or returns unusable content, it asks for pasted text or an upload. Either way: "Do NOT silently fabricate a lesson."